The output template of `generate-account-plan`, a command in the partner-built Common Room plugin, has a title and eight sections:

```
## Account Plan: [Company Name]
### Executive Summary
### Account Overview
### Stakeholder Map
### Engagement Analysis
### Recent News [If web search was run]
### Opportunities
### Risks
### Prioritized Action Items
```

Recent News is conditional. It appears only if Claude ran a web search, and it reports the findings with sources and dates.